**Taking our Claude Managed Agents prototype to production. Right now one Ruby method creates the agent and then starts the session. What should change?**

Split that method in two. The `client.beta.agents.create` call belongs in setup and runs once; it should not be in the request path. Agents are persistent, so the code that handles requests needs only the stored agent ID and calls `client.beta.sessions.create` with it:

```ruby
def start_session(client, agent_id, environment_id)
  client.beta.sessions.create(
    agent: agent_id,
    environment_id: environment_id
  )
end
```

For the setup half, the recommended route is to define the agent and its environment as version-controlled files and sync them with the Anthropic CLI's `ant apply`. Creating them in Ruby remains available for when you must provision programmatically, and that code still goes in setup.